**What the Frontend Design Plugin Avoids and What It Pursues**

The Claude marketplace listing for the Frontend Design plugin describes it partly by contrast with generic AI-generated designs. It claims that the plugin lets Claude produce production-grade frontend interfaces that stand out from such work, delivered as polished code with bold aesthetic choices, high-impact animations, context-aware visual details, and distinctive color palettes and typography.

Three common patterns are intentionally avoided, and four areas are named among the plugin's key design areas. The table arranges them by topic.

| Topic | Intentionally avoided | Key design area |
|---|---|---|
| Type | Generic system fonts | Thoughtful typography with unexpected font pairings |
| Color and surface | Predictable purple gradients | Visual depth through gradients, textures, and layered effects |
| Components and layout | Cookie-cutter components | Spatial composition with asymmetry and grid-breaking elements |
| Movement | None named | Orchestrated motion and scroll-triggered interactions |

Gradients appear in both columns. The plugin stays away from the predictable purple kind, while gradients in general remain one of its means of creating visual depth, together with textures and layered effects.

A user reaches this behavior through an ordinary request, because the skill switches on automatically when Claude is asked to build a frontend interface. The listing's sample requests cover three kinds of interface: a settings panel ("Design a settings panel with dark mode support"), a dashboard ("Create a dashboard for a music streaming app"), and a landing page ("Build a landing page for an AI security startup").